Editors at a magazine publisher report that their style-guide plugin has disappeared, though nobody uploaded a new build. Earlier, an organization owner had let that build through in claude.ai after it failed its check, and that permission no longer stands.

This matches how content scanning, the Claude Enterprise setting that scans stored plugin versions, handles allowed failures. While a failed version is allowed, the Plugins API can report its `content_scan` as `completed` with `warn`. When the version stops being allowed, the API reports the verdict of its newest completed scan. If the version is the one served to members and that verdict is `fail` or `unknown`, the plugin is withheld from them, and an earlier version is not served in its place.

To confirm the cause, the developer reads the served version with `GET /v1/organizations/plugins/{plugin_id}/versions/{version}` and looks at the `assessment` in `content_scan`.